Placement rules for a mid-conversation system message in the Claude API cover what precedes it, what follows it, and one forbidden slot. The `role: "system"` entry must come after a user message, or after an `assistant` message that ends in server-tool use. It must be the last entry in `messages` or have an `assistant` turn right after it. It cannot be `messages[0]`. The feature itself works only on supporting models, and others return a 400.

```typescript
messages: [
  { role: "user", content: "Plan my trip." },
  { role: "system", content: "Use metric units." }, // follows a user message, last entry
],
```